An organization can block a directory connector that members have asked for, and it can equally block one that no member has asked for. In Anthropic's beta organization API both cases use the same POST request, which blocks the one connector identified by `directory_connector_id`:

```
POST /v1/organizations/connector_request_blocks/{directory_connector_id}
```

The resulting block is a Connector Request Block, and the endpoint is named Set Connector Request Block.